**Keeping Sealed Safety Data in a bucket we control**

*We'd like one workspace's Sealed Safety Data to land in storage that our infrastructure team manages. What's the feature called, and what's the rough shape of the work?*

You want customer-owned storage, which is part of Enterprise Frontier Safeguards (EFS, currently in beta). It keeps a workspace's Sealed Safety Data in a bucket inside your own cloud account, Amazon S3 being one option. At a high level, you create the bucket, connect it in the Claude Console, and then confirm that the Sealed Safety Data is arriving there.

Choose the bucket carefully. Its first use ties it to your Anthropic organization, and you should treat that tie as permanent.